At a subtitling studio, a producer presses Halt on two different jobs. In the first, background work carries on. In the second, pending tool calls are closed out. The developer suspects a bug in the button.

Both results are expected in Claude Managed Agents (beta), because the reach of a `user.interrupt` event depends on the kind of work in the session.

If workflow runs are open, the interrupt ends none of them. A run that's running can keep the session `running`, so the usual `session.status_idle` event might not arrive.

In a session with async tools, the agent calls its tools from scripts that it writes. There the interrupt also ends the unfinished scripts on the threads that it reaches and closes their calls.

The studio's Halt button should therefore not promise that every piece of work is over when workflow runs are open.